**Q: My understanding is that if I reword a RoomieAI message in Common Room, the change only applies to that one enrollment. Correct?**

No, the edit outlasts the enrollment. According to the contact-actions skill in the Common Room plugin, edits to messages written by RoomieAI are saved on the contact and reused in later enrollments. The limit lies elsewhere: filter runs, where the audience is a segment, filter or signal rather than a list of named contacts, can't carry edits. For contacts without a saved edit, RoomieAI writes the message at send time. The skill tells Claude to say this to the seller.